# Writing tooltip text for a Security posture dashboard

A dashboard built on the Compliance API's Security posture response needs a short explanation for each control's `status`, the reason behind its `rating`. The tooltips below cover controls whose result no attestation (a person's saved verdict) has changed.

| `status` | Tooltip | `rating` |
| --- | --- | --- |
| `passed` | Meets the recommended value | `passed` |
| `matches_profile` | Equals the recommended value | `passed` |
| `exceeds_baseline` | Stricter than recommended | `passed` |
| `failed` | Does not meet the recommended value | `failed` |
| `review` | Looser than recommended | `failed` |
| `not_attested` | No attestation is in effect | `not_attested` |
| `attestation_not_enabled` | Nobody can attest to this | `not_attested` |
| `descriptive` | Reported, not rated | `descriptive` |
| `not_applicable` | Does not apply to this organization | `descriptive` |
| `not_evaluated` | A needed setting could not be read | `descriptive` |

The first five rows are what an automatic check produces with no attestation, and the next two are what an unattested manual control gets.

Some wording needs care. "Pending review" is a wrong label for `review`: the Security posture page shows it as Failed, and it has no connection with the attestation state `review_due`. For `not_evaluated`, the unreadable setting may be the control's own or one that decides whether the control applies. The `descriptive` status belongs to information-only controls, whose attestations are never returned, so those rows need no attestation panel.

Two footnotes help readers who compare the dashboard with the Security posture page. The page labels `attestation_not_enabled` as Descriptive even though its rating is `not_attested`. It also shows Passed for an automatic control with a failing check and a Completed attestation in effect, which the API reports as `failed`. Because an omitted attestation can also produce `failed`, that tooltip needs a second line saying so.